`user_id` and `workspace_role` are the two body parameters of the Claude API's Create Workspace Member endpoint (`POST /v1/organizations/workspaces/{workspace_id}/members`). `user_id` is a string, the ID of the User being added. `workspace_role` is the role of the new Workspace Member, and it cannot be `workspace_billing`. A body with both looks like this:

```json
{
  "user_id": "user_01WxYzAbCdEfGhJkMnPqRsTu",
  "workspace_role": "workspace_admin"
}
```